**Is there a separate beta URL for the Claude API, or how else does a hand-written request opt in to something still in beta?**

You opt in with a header. Put the feature's beta ID in `anthropic-beta` and keep sending `Content-Type`, `x-api-key` and `anthropic-version` alongside it.

Refusal fallbacks on Claude Fable 5.2 show the pattern. This beta feature re-runs a request declined by safety classifiers on another model, and the call still goes to `/v1/messages`:

```bash
curl -s https://api.anthropic.com/v1/messages \
  -H "Content-Type: application/json" \
  -H "x-api-key: $ANTHROPIC_API_KEY" \
  -H "anthropic-version: 2026-10-21" \
  -H "anthropic-beta: server-side-fallback-2026-07-01" \
  -d '{
    "model": "claude-fable-5-2",
    "max_tokens": 16000,
    "fallbacks": [{"model": "claude-opus-4-8"}],
    "messages": [{"role": "user", "content": "Hello"}]
  }'
```

The `fallbacks` parameter is rejected by the Batches API, is unavailable on Amazon Bedrock, Vertex AI and Microsoft Foundry, and is not listed for Claude Platform on AWS.